Yuki builds game assets on Windows and wants Claude Code to refuse whole-folder deletions, whether written Unix-style or the PowerShell way.

A PowerShell script used as a Claude Code `PreToolUse` hook, which runs before a tool call, fits. She saves `.claude/hooks/block-rm.ps1`:

```powershell
$callInput = $null
try { $callInput = [Console]::In.ReadToEnd() | ConvertFrom-Json -ErrorAction Stop } catch {}
if ($null -eq $callInput) {
  '{"hookSpecificOutput": {"hookEventName": "PreToolUse", "permissionDecision": "deny", "permissionDecisionReason": "Hook could not read its input"}}'
  exit 0
}

$command = $callInput.tool_input.command

if ($command -match 'rm -rf|Remove-Item.*-Recurse') {
  @{
    hookSpecificOutput = @{
      hookEventName = "PreToolUse"
      permissionDecision = "deny"
      permissionDecisionReason = "Destructive command blocked by hook"
    }
  } | ConvertTo-Json
} else {
  exit 0
}
```

It parses the JSON on stdin and denies commands containing `rm -rf`, or `Remove-Item` followed by `-Recurse`. Anything else exits with no decision, leaving the normal permission flow in charge.